**Watermark bookkeeping in an MCP Events server**

The webhook cursor watermark in SEP-3415 (MCP Events Extension, 2026-10-05) is a resume position that is safe for the client to persist. To compute it, the MCP server tracks, for each active subscription, the upstream position and acknowledgement status of in-flight events. It leaves `cursor_N` out of event N's payload until the events before N are acknowledged or given up on. A server SDK has to implement this bookkeeping. The state lives in memory, is scoped to the subscription's TTL, disappears on restart and is rebuilt when the client refreshes.